**Q: Do I pass `model` and `messages` straight to the batch create call in the Anthropic Python SDK, like a normal Claude request?**

No. In the Message Batches API those settings belong to each individual request. `client.messages.batches.create` takes a `requests` list, and every item pairs a `custom_id`, an identifier that you choose, with `params` holding the Messages API parameters:

```python
import anthropic
from anthropic.types.message_create_params import MessageCreateParamsNonStreaming
from anthropic.types.messages.batch_create_params import Request

client = anthropic.Anthropic()

message_batch = client.messages.batches.create(
    requests=[
        Request(
            custom_id="tides-1",
            params=MessageCreateParamsNonStreaming(
                model="claude-opus-5-6",
                max_tokens=16000,
                messages=[{"role": "user", "content": "Explain how tides work"}]
            )
        ),
    ]
)

print(message_batch.id, message_batch.processing_status)
```

The call returns a batch object. Its `id` identifies the batch, and `processing_status` reports its current state.